# Scenario: a research preview MCP tunnel on two hosts starts failing

A team runs a Claude Enterprise MCP tunnel on two Docker Compose hosts, and a member reports that a connector's tools return errors in claude.ai. Here is how the operator, Dana, reasons through it.

*Do the standard checks apply?* The tunnel's page has no **Connect tokens** section, which identifies a research preview tunnel just as a **Beta** badge or **Beta token** would. Both hosts run release 3.0.0, the minimum, so she can continue. Below that release, she would follow the upgrade from research preview or contact her Anthropic account team.

*Which host is at fault?* No procedure tells her to test one particular install, so she reads the proxy log on both and has the member repeat the tool call, aiming for a new `request completed` line on each host:

```bash
docker compose logs --since 2m mcp-proxy | grep "request completed"
```

*Host A shows `404`.* The proxy got as far as routing, where it logs either `request completed` with the MCP server's status or a proxy error. A `404` can point to a wrong path in the connector URL, so Dana compares that path with what the server expects. Had she met a `421` or a redirect, she would have looked it up among the proxy errors.

*Host B shows no new line.* She checks its tunnel client's connection to Anthropic first, then moves to the second point of failure, the TLS handshake between Anthropic and the proxy:

```bash
docker compose logs --since 15m mcp-proxy
```

She is looking for `tls handshake failed` or `refused inner TLS handshake`. Routing on host B comes only after that check.